**`APIError` and the general error classes in Ruby**

`APIError` is the widest of the Anthropic Ruby SDK's classes for Claude API failures in `Anthropic::Errors`, and it rescues everything described here. `APIStatusError` covers each error response and each error event in a stream. `APITimeoutError` means the SDK stopped waiting. `APIConnectionError` covers every connection failure, client timeouts and mid-stream drops included. The error's `error_code` and `type` values are symbols.

```ruby
begin
  # call the Claude API
rescue Anthropic::Errors::APITimeoutError => e
  # client timeout
rescue Anthropic::Errors::APIConnectionError => e
  # other connection failures, including mid-stream drops
rescue Anthropic::Errors::APIStatusError => e
  # error response or stream error event
end
```